# Missing permissions versus built-in limits of the Microsoft 365 connector

When Claude falls short on a task through the Microsoft 365 connector in Claude Desktop (Claude for Government), the first thing to settle is whether a permission would help. Some problems disappear once a Microsoft Graph permission is approved. Others are handled by changing what the member does.

The clear permission case is a connector tool that returns a permission error. The Graph permission that the tool depends on has not been approved on the agency's Microsoft Entra app registration. An administrator adds it under **API permissions**, selects **Grant admin consent** again, and only then selects it under **Access** on the **Microsoft 365** card.

Editing part of a document belongs to the other group. The connector hands Claude the text of a PDF or Office file and never the file itself, whichever permissions are selected. Claude can read such a file but cannot fill it in or alter a portion of it. For that work, the member downloads the file and attaches it in Cowork, or in Chat with **Advanced file analysis** on.

OneNote has its own limit. Claude may locate a OneNote file, yet it cannot open notebooks or read their pages. Exporting the pages from OneNote as a PDF and saving that PDF to OneDrive or SharePoint puts the content where Claude can read it.

A wrong file count for a OneDrive or SharePoint folder comes from how the number was obtained: Claude estimated it, or drew it from a search, which can include files outside the folder. The member should ask Claude to open the folder and produce a numbered list of every file, without relying on search results.